# Troubleshooting Update a Memory on Amazon Bedrock

These entries cover the Update a Memory endpoint of the Managed Agents beta API on Amazon Bedrock. A memory is a text document at a path inside a memory store.

## The request fails with HTTP status 409

Check whether the body includes `precondition`. This optional parameter, a `BetaManagedAgentsPrecondition`, states a condition that the memory must meet for the update to apply, and a failed condition produces a 409. Without `precondition`, the update is unconditional.

## The update succeeded, but `content` is `null`

The endpoint returns a `BetaManagedAgentsMemory` object, whose `content` is `null` under `view=basic`. Updates default to that view, so the `null` is expected.

## The text did not change

Confirm that the body had a `content` value. When that optional parameter is omitted, the stored text is left as it was, which is what a rename-only update relies on.

## The new text may be too large

`content` accepts UTF-8 text up to 102,400 bytes (100 kB). The limit counts bytes, not characters.

## The new path is not accepted

Test the `path` value against each rule:

- It starts with `/`.
- It has between 1 and 20 segments.
- No segment is empty, `.` or `..`.
- Its length is at least 2 and no more than 1,024 bytes.
- It is in Unicode Normalization Form C.
- It has no control characters, no format characters, and neither U+2028 (line separator) nor U+2029 (paragraph separator).

## A path looks right but does not match

Paths are case-sensitive, so `/Notes/todo.md` differs from `/notes/todo.md`.